**Q: I'm new to this API and about to write my first network rule for a Claude Tag Bundle. What does the JSON body need to contain?**

Two parameters, `action` and `match`. The Claude API's beta Create Bundle Domain endpoint (`POST /v1/organizations/claude_tag/bundles/{bundle_id}/domains`) uses them to build a Bundle Domain, the rule that allows or blocks requests in the sessions that can use the Bundle.

`match` selects the requests that the rule covers. It takes `hosts`, plus the optional `methods`, `path_patterns` and `ports`. `action` decides what happens to those requests, and it is an object rather than a plain string: `{"type": "allow"}` lets them through, and `{"type": "block"}` refuses them.

This body refuses requests to one host:

```json
{
  "action": {"type": "block"},
  "match": {"hosts": ["example.com"]}
}
```